**Q: I mostly use Claude in the browser. Can I actually use plugins there, or is that a desktop thing?**

The browser works. Plugins can be installed and used directly in Claude chat, and they appear in two places: in chat on the web, and in the Chat tab of the Claude Desktop app. Someone who talks to Claude only in a browser therefore has access to plugins in chat, as does someone who opens Claude Desktop and stays in its Chat tab. Plugins in chat are generally available on the Pro, Max, Team, and Enterprise plans. Once a plugin is installed, typing / or clicking + in the chat shows the skills that come with it.